Dmitri reviews code all day in Claude Code. He wants different keys inside the viewer that shows changes and inside pop-up menus, without touching how typing works.

Claude Code's keybindings file, `~/.claude/keybindings.json`, scopes each block with a `context`, and menus, dialogs and views have their own:

- `Settings`, `Help`, `ThemePicker`, `Plugin`: the settings menu, help menu, theme picker and plugin dialog
- `Tabs`: tab navigation components
- `Select`: generic select/list components
- `Attachments`: image attachment navigation in select dialogs
- `Footer`: tasks, teams, diff and artifacts indicators
- `MessageSelector`: message selection in the rewind and summarize dialog
- `DiffDialog`: diff viewer navigation
- `DiffPanel`: the diff panel is open
- `ModelPicker`: model picker effort level
- `EffortSlider`: the slider opened by `/effort`
- `Agents`: agent view (`claude agents`)
- `Scroll`: conversation scrolling and text selection in fullscreen mode

For the diff viewer, Dmitri writes a block with `"context": "DiffDialog"`.